**Q: Since the triage already reviewed the incoming letter, I assume a firm reply drafted through `/ip-legal:cease-desist` doesn't need another approval checkpoint. Correct?**

No, the checkpoint runs again. In the ip-legal plugin of Anthropic's claude-for-legal repository, when receive mode ends with a decision to respond firmly, the skill tells Claude to hand off to send mode:

```
/ip-legal:cease-desist --send
```

The context from the triage is pre-populated so that the draft is framed as a response letter. That handoff triggers the send-mode gate anew. The gate is the pre-delivery check that runs before any final draft is written to disk, and it surfaces the approver and automatic escalations from your practice profile's approval matrix. Completing the triage does not replace it.